`activeSessions` is the in-memory `Map` at the center of the webhook sample in the Zoom plugin's minutes-calculation guide (anthropics/knowledge-work-plugins). It is keyed by session id, and each entry holds its own `participants` Map, keyed by `participant_id`, with join and leave times. A comment in the sample warns that a database should replace this in-memory storage in production.

```javascript
// In-memory storage (use database in production)
const activeSessions = new Map();
const usageRecords = [];

function handleSessionStarted(payload) {
  const { object } = payload;
  activeSessions.set(object.id, {
    sessionId: object.id,
    sessionName: object.session_name,
    startTime: new Date(object.start_time),
    participants: new Map()
  });
}
```